During a session on Gambit Robotics' kitchen device, Claude keeps the full session in context: the recipe, prior steps, elapsed time, user preferences and what just happened. It watches the stove with vision and thermal data and adjusts its guidance to what is actually happening. Anthropic's case study says that in this device Claude pauses or asks instead of guessing when something is unclear. If users swap ingredients, change doneness preferences or go out of order, Claude updates the plan without restarting.